**Q: I assumed threads in a Claude Code project would pick up the SessionStart hook committed in our repo, like any other cloud session. Dependencies are missing, though. What did I get wrong?**

A cloud thread in a project doesn't run hooks from a repository's `.claude/settings.json`, so the committed SessionStart hook (the command meant to run when a session starts or resumes) is skipped. The fix depends on where the thread runs. In an Anthropic-hosted environment, install the dependencies with a setup script, which is part of the cloud environment's configuration and runs before Claude Code launches. In a self-hosted environment, which runs on your organization's own infrastructure, put the hook in the runner host's settings instead of the repository's.